**The `anthropic.sessions.create` span in Claude Managed Agents traces**

`anthropic.sessions.create` is the OpenTelemetry span that the Claude SDK emits for the request that creates a Managed Agents session. It records five identifying attributes: `anthropic.session.id`, `gen_ai.agent.id`, `gen_ai.agent.name`, `gen_ai.request.model` and `anthropic.session.environment.id`. Every later span for the session, whether the SDK or the Claude API produced it, repeats the same `anthropic.session.id`. Setting that attribute on your own spans makes them part of the same query. Both SDK and API tracing are in beta, so span names and attributes can change between versions.

```python
# Python: span is your own open OTel span, session is the created session
span.set_attribute("anthropic.session.id", session.id)
```